`egress.mode` set to `closed` or `gateway` calls for a check when self-hosted Claude Managed Agents on Kubernetes is upgraded from 0.16.0 or earlier. Run the startup checks yourself and close any open route. Sandboxes don't start if they can reach the internet over IPv6, or if they can reach node-level DNS such as NodeLocal DNSCache.